**Q: Which actions does the computer toolset's tool use block cover? I want my handler to have a branch for each.**

`BetaComputerToolUseBlock` in the Claude beta Messages API has 17 member block types, one per computer action. Three concern the keyboard: key, hold key and type. Eleven concern the pointer: cursor position, mouse move, left mouse down, left mouse up, left click, left click drag, right click, middle click, double click, triple click and scroll. The remaining three are wait, screenshot and zoom.

The type names follow one pattern, as in `BetaComputerHoldKeyToolUseBlock`, `BetaComputerLeftClickDragToolUseBlock` and `BetaComputerZoomToolUseBlock`. The computer wait action, `BetaComputerWaitToolUseBlock`, is a different type from the wait tool definition `BetaWaitTool20261101`.